A founder has designed her whole product around agents that take actions, but they fail often enough that staff must check every transaction. She wants to know whether another startup got past this stage, and how.

Vambe, a Chilean conversational AI company, had built its product vision around function calling, meaning agents that execute actions rather than only respond, and existing models weren't accurate enough. Co-founder Diego Chahuán said that trying Sonnet 3.5 when it launched "felt like discovering fire." According to Vambe's Claude Platform case study, the team could then chain multiple API calls, handle edge cases it had written off as impossible, and trust the AI to process payments or book appointments without human verification at every step. At the time of the case study, Vambe's developers were using Claude Opus 4.5 and Claude Code.